Did my workload exchange a token at all, why was the exchange rejected, and what did the token contain? For a workload that reaches the Claude API through Idira Secure Workload Access and Workload Identity Federation, one screen answers all three questions. It lists the token exchanges, names the reason behind a `401` `authentication_error`, and lets you read the claims of the JWT-SVID (the SPIFFE identity token) once you make a test call. That screen is the **Authentication events** tab in the Claude Console.